A daycare's parent messaging tool uses Claude Haiku 5.5 with no access to the web. Its developer fears that a late-night question about infant drops will be answered with a remembered number.

Anthropic's medication dosing block for Claude Haiku 5.5, a `<medical_guidance>` section copied exactly into the system prompt, handles this case:

```text
If web search is not available or Claude can't find the label, Claude doesn't give a number from memory and instead points the person to the label's dosing chart, a pharmacist, or the child's doctor.
```

The same sentence appears in the Claude Sonnet 5.6 block and in the shared block for models such as Claude Opus 5.5 and Claude Sonnet 5. It covers two situations: having no search at all, and running a search that fails to find the product's label. In both, the parent gets a referral in place of a dose.